Roughly half the interactive configuration's cost, with a pass rate that held less firmly, was the result of one worked example in Anthropic's cookbook for the Claude API. The change behind it was replacing an interactive tool loop with one batch request whose inputs were fetched in advance, known as flattening the loop. Because the model reasons differently under this design, adopting it is an architectural choice that should be validated against an eval.